**When a settings file's body contains its own `---` line**

A plugin settings file for Claude Code may use `---` as a separator in the markdown below its frontmatter:

```markdown
---
field: value
---

# Body

Here's a separator:
---

More content after the separator.
```

The opening and closing markers at the top are the only ones that bound the frontmatter. For that reason, the plugin-settings parsing guide in the plugin-dev toolkit says body extraction handles this case correctly with the pattern `awk '/^---$/{i++; next} i>=2'`.